A founder reviewing costs for a subtitle-translation assistant on Claude Sonnet 5.6 has an idea: have the Claude API throw away any outdated reasoning on every conversation, since discarded content should be free.

Only part of that holds. Under the beta setting `prefix_mismatch_behavior: "drop_block"` (inside `thinking.block_binding`, with the header `thinking-binding-controls-2026-08-01`), the API drops thinking blocks that fail the prefix check, meaning blocks whose preceding `system`, `tools` or messages changed after Claude wrote them. Those dropped blocks aren't billed. Dropping them can still cost more, though, so it isn't a dependable way to save money.

`"drop_block"` fits recovery: after a 400 error, send it on that conversation's later requests. It shouldn't go on all conversations to hide errors. To avoid causing the failures at all, keep the integration append-only: return assistant turns unchanged, reuse one copy of `system` and `tools`, and add updates as new messages at the end.